A setting reads differently this week than it did last week, and you want to know which person altered it and at what time. Repeating `GET /v1/compliance/organizations/{org_uuid}/settings` will not tell you, because that effective organization settings endpoint keeps no snapshots and returns only the state at read time. For the author and timing of a change, Anthropic's Compliance API has another tool, where changes to most of these settings appear as events: the Activity Feed.